Seeing strong results for his firm's Claude Enterprise settings, sales director Viktor asks the IT lead whether he can tell customers that the company's Claude setup is "certified secure by Anthropic."

He can't base that claim on the security center. This page, opened through "Security posture" in Organization settings, offers guidance and makes no guarantee. What its checks establish is how the organization's settings compare with Anthropic's recommended configuration. Neither the page nor the PDF report downloaded from it counts as a security certification.

The IT lead should also point out that the results have two origins. Claude checks some controls automatically, people confirm others manually, and the security center labels the two separately. An accurate statement from Viktor would say that the firm reviews its settings against Anthropic's recommendations.